**The three message templates in StockPilot's notify-templates skill**

StockPilot is an inventory-management agent for an outdoor-gear retailer, used in Workshop W5 of Code with Claude 2026, "Compose multi-agent systems with Skills and MCP". Among its skills is notify-templates, kept in the anthropics/cwc-workshops GitHub repository at `agent-decomposition/.claude/skills/notify-templates/SKILL.md`. According to its description, Claude should load it whenever the task is "notify", "alert", "email" or "tell ops".

The skill's premise is that "Notifications are template fills, not creative writing." Claude is told not to spawn a subagent, and instead to fill each double-braced slot from data it already holds and append the result to the outbox, the file where notifications are written.

The first template is a low-stock Slack alert. Its last line is either `PO {{po_id}} placed for {{qty}} units (ETA {{eta}})` or `Awaiting review — {{reason}}`, where PO means purchase order.

```
:warning: *Low stock* — {{sku}} ({{product_name}})
On hand: {{on_hand}} · Reorder point: {{reorder_point}} · Days of cover: {{days_cover}}
{{action_line}}
```

A supplier email asks for confirmation of an order and states the requested delivery date:

```
Subject: PO {{po_id}} — {{qty}} × {{sku}}

Hi {{supplier_name}},

Please confirm PO {{po_id}} for {{qty}} units of {{sku}} ({{product_name}}) at ${{unit_price}}/unit.
Requested delivery: {{requested_date}}. {{expedite_note}}

Thanks,
StockPilot
```

The third template, the escalation, covers cases where a human needs to review a recommendation:

```
:octagonal_sign: *Review needed* — {{sku}}
Recommended qty: {{qty}} (confidence {{confidence}})
Flags: {{flags_csv}}
Reason: {{reason}}
```

Here the flags are supplied as a comma-separated list.